The cold-start-interview skill of the Legal Builder Hub plugin, in the anthropics/claude-for-legal GitHub repository, includes a freshness-reminder question. It tells Claude to ask this question after the allowlist and deployment-context questions and before the five profile questions. The user is asked how long reference material bundled in a community skill, such as regulations, statutes or procedural templates, should be trusted before a reminder to verify that it is still current. The scripted prompt notes that 6 months is a common default for regulatory content.